**Why is `content` filled in when I retrieve one memory but missing from my list results?**

Check the `view` value on your list call. Memory list endpoints in Claude Managed Agents (beta) accept `view: "basic"` or `view: "full"`, and that setting controls whether `content`, the text of the memory document, is populated. Ask for `"full"` when you need the text in a listing.

The single read gives you text because GetMemory, `GET /v1/memory_stores/{memory_store_id}/memories/{memory_id}` (SDK method `retrieve`), defaults to `view="full"`. Since each memory can be as large as 100KB, one workable pattern is to list with `"basic"`, pick the `mem_...` IDs you care about, and retrieve only those. These endpoints use the `agent-memory-2026-07-22` beta header.